SSH from Windows over OpenSSH, in third-party (3P) deployments of Claude Desktop, changed its sign-in pattern in v4.16336.0 (2026-11-03). Each connection signs in at least twice and keeps those sign-ins open. A per-user login limit on the host must therefore leave room for them, and a one-time code or push is asked at each sign-in. The sign-in dialog offers Remember password, an option that can be turned off.